**Q: After every run I spend ages tidying plate-reader exports by hand. Would that make a decent Claude skill?**

It would. "Run clean-up" is one of the well-scoped examples in Claude Academy's AI Fluency for Scientists (beta) course. A skill is a set of written instructions that Claude opens when a job matches it, and this one tells Claude to:

- turn the export into a table with the columns well, sample, replicate and value
- flag any replicate that differs from the others by more than 20%
- add one summary row per sample
- change no values
- list any rows it couldn't place

You need it after every run, and reshaping and flagging is slow for you but quick for an AI. It is also verifiable, because you can spot-check the table's values against the original export.